The `max_retries` option of the Anthropic Ruby SDK can be set at two levels. On `Anthropic::Client.new` it is the default for all Claude API requests from that client: its value is 2 unless changed, and 0 disables retries. Inside `request_options` on an individual call, it applies to that request only.

```ruby
anthropic = Anthropic::Client.new(max_retries: 0) # default is 2

anthropic.messages.create(
  max_tokens: 1024,
  messages: [{role: "user", content: "Hello, Claude"}],
  model: :"claude-opus-5-6",
  request_options: {max_retries: 5}
)
```